**Q: So my eval suite runs fine on my laptop, but in our CI job `claude plugin eval` just exits 1 on a fresh checkout. Same thing happened locally once when I added `--json`. What's going on?**

The trust prompt is a likely cause. For a plugin directory that isn't trusted yet, Claude Code has to ask `Trust this plugin directory?` before loading it. It can't ask when stdin or stdout isn't a terminal, or when the command runs under `--json`, so it exits 1 instead. The prompt is skipped if the directory was already trusted, if the target is the name of an installed or skills-directory plugin, or if you pass `--trust-plugin`. Use that flag only for a plugin you'd run on your own machine.